**There's a carve-out for self-hosted setups in the data terms for Managed Agents async tools. I read it as lifting both the ZDR and the HIPAA limits. Right?**

Only one of the two. Async tools in Claude Managed Agents (beta) are not eligible for zero data retention (ZDR), and the one exception is self-hosted Managed Agents under Legacy ZDR. Both parts of that phrase matter: the setup is self-hosted, and it falls under Legacy ZDR.

That carve-out says nothing about HIPAA. The HIPAA status is "Not eligible," it applies to all Managed Agents sub-features, and no exception is listed for it. A self-hosted setup under Legacy ZDR is therefore eligible for ZDR with async tools but still not eligible for HIPAA.